**Getting server logs under MCP 2026-07-28**

Under the 2026-07-28 revision of the Model Context Protocol, logs are requested one request at a time. No session-wide `logging/setLevel` call exists any more. For a request that carries no opt-in, the server is forbidden (MUST NOT) to send `notifications/message`. For one that does, the logs come back on the SSE response stream of that same request. The opt-in is a stamp that the client places on every outgoing request for which it wants logs:

```
_meta["io.modelcontextprotocol/logLevel"]
```